# Choosing where Claude Desktop on 3P gets its configuration

Claude Desktop on third-party (3P) has one set of configuration keys, listed in its configuration reference, and every kind of deployment uses them. The choice between configuration on the device and the Enterprise Admin Console changes three things: where you set the keys, how they reach the app, and how you write the values.

**Choose configuration on the device if the settings should live on your machines or your own server.** The configuration can sit in an MDM (mobile device management) profile or registry policy, in the local configuration file, or on a bootstrap server that the device points to. The app reads it at launch, or fetches it from your bootstrap server. An MDM profile in this model carries either the full configuration or the bootstrap keys. You write values as strings in a macOS profile or the Windows registry, and as JSON in the Linux file or a bootstrap response.

**Choose the Enterprise Admin Console if the settings should follow each user's work account.** The configuration lives in your organization's settings on claude.ai, which Anthropic hosts. Each user signs in with their work account, and the app downloads the settings that apply to that person. You enter values in fields on the console's pages, import a file, or send JSON in an Admin API request.

**Do you need MDM?** A console deployment doesn't require an MDM profile. Check for profiles that are already on your devices, though, because a profile on the device can still decide some settings, or keep that device off the console.